A support tool that answers questions about a product manual may attach the whole manual, about 50KB, as the `system` prompt of every Claude API call. The questions differ, but the manual is identical each time, and it makes up most of the input. Reducing the cost of such repeated context is the job of prompt caching. After an initial request at full cost, the cached part becomes cheaper on the requests that follow. In the TypeScript SDK, the simplest switch is a top-level `cache_control: { type: "ephemeral" }`.